`BetaWorkspaceMember` is the object returned by Create Workspace Member, the beta Claude API endpoint that adds a user to a Workspace. It has four fields: `type`, `user_id`, `workspace_id` and `workspace_role`. The `type` field gives the object type and is always `"workspace_member"` for Workspace Members. `user_id` and `workspace_id` are strings, and `workspace_role` holds the member's role.

```json
{
  "type": "workspace_member",
  "user_id": "user_01WxYzAbCdEfGhJkMnPqRsTu",
  "workspace_id": "wrkspc_01AbCdEfGhJkLmNpQrStUvWx",
  "workspace_role": "workspace_admin"
}
```